Priya maintains a check that rejects certain prompts before they reach Claude. Her worry is ordering: some of her team's shortcuts run shell commands as they unfold, and a rejection that arrives after those commands have run is of little use.

In Claude Code 2.1.299, `UserPromptSubmit` hooks were changed to run before a skill or custom slash command expands. Because the hook now comes first, a hook that blocks the prompt also stops the shell commands embedded in that skill or command. Priya gets this order by running 2.1.299.

One related change matters if she declares the hook inside a skill. A skill's own front-matter `UserPromptSubmit` hook first runs on the prompt after the one that invokes the skill. It therefore does not inspect the invoking prompt itself, and she should not count on it to block that first prompt.